`-1` for Go's `MemorySyncInterval`, `null` for TypeScript's `memorySyncIntervalMs` and `None` for Python's `memory_sync_interval` each disable memory support on an `EnvironmentWorker` for self-hosted Claude Managed Agents (beta). Such a worker neither downloads nor syncs memory stores. A session that has stores attached still runs, but without them, while its system prompt goes on describing them. Reserve the setting for workers whose sessions attach no stores.

```python
worker = EnvironmentWorker(
    client,
    environment_id=environment_id,
    environment_key=environment_key,
    workdir="/workspace",
    memory_sync_interval=None,
)
```